**Same stop, two sessions, two different idle reasons. What decides it?**

The state of the scripts does. In a Claude Managed Agents session with async tools (beta), a thread that gets no message after a stop goes idle once every script has either ended or needs an answer. With no script open, the idle event carries the stop's own reason, for example `budget_reached` or `retries_exhausted`, although after a refusal it can be `end_turn`. With a call waiting on you, the reason is `requires_action` instead. An error that comes as a thread starts to run again is the exception: the thread can then go idle with `retries_exhausted` even though scripts are open.